A developer at a small print shop wants Claude to fill in one job number in a desktop program and press two buttons. She worries that she must write code for every possible thing Claude could do to a desktop before anything will run.

She doesn't. The computer toolset is a beta class in the Anthropic Python SDK (version 1.12.0 or later) and TypeScript SDK for computer use, in which Claude requests desktop actions and her program performs them. She subclasses it and implements only the actions that the task needs. For this job three are enough: `screenshot` to show Claude the window, `left_click` for the field and buttons, and `type` for the job number. Any action she leaves unimplemented is sent to the API as disabled, so her subclass can stay at three methods.